A support-team trainer retyped a Claude Academy link from a slide shown in a meeting and asked Claude to open it. The reply mentioned `not_found`.

The Claude Academy connector reads an item from Anthropic's learning site using the path of the link it is given. That can be a path on academy.claude.com such as `/tutorials/…`, `/courses/…`, or `/use-cases/…`, or the full URL starting with `https://`, like this one:

```
https://academy.claude.com/tutorials/creating-your-first-skill
```

A typo in the link produces `not_found`. For that error, and for `invalid_path`, the remedies are the same: check the link, or search first and use the URL from a result. The trainer can ask Claude to search Academy for the topic on the slide, then open the item from the returned link.